**`search_meetings` (Zoom MCP server)**

`search_meetings` is the Zoom MCP server tool that opens the semantic search path in the zoom-mcp skill of the partner-built Zoom plugin for Claude. In the skill's example it receives a query `q`, a date range set by `from` and `to` in YYYY-MM-DD form, and a `page_size`:

```text
search_meetings
  q: "Q4 budget discussion"
  from: "2026-03-01"
  to: "2026-03-06"
  page_size: 20
```

A meeting is then chosen from the results, and its assets are retrieved.